Before Claude creates, changes or deletes a record in Mitratech TeamConnect, it asks the user to approve the tool that would do so. That is the behavior stated in the Claude marketplace listing for the Mitratech Legal plugin. The listing also notes that the majority of the plugin's tools do nothing except read data.